**Glossary: the four savings ceilings in a Claude API cost review**

*Lever.* A change that lowers what an application spends on the Claude API per completed task.

*Savings ceiling.* The most a lever could save, computed only from the slice of spend that the lever touches. A review normally sizes four of them: prompt caching, batch processing, input hygiene, and effort or model changes. A lever that the target platform does not support is dropped before sizing.

*Caching ceiling.* The saving from re-billing a reusable prompt prefix at the model's cache-read rate, which differs by model. Input qualifies for that prefix only when it meets two conditions together: many requests share it, and its bytes do not change between them. Payload that is unique to one request can never be cached. The ceiling is therefore small when such payload dominates, and also when caching already works well.

*Batch ceiling.* 50% of the spend on standard-tier requests whose results nobody is waiting for. A request with a person waiting on the other end adds nothing to this figure.

*Input-hygiene ceiling.* The portion of input spend consumed by reference material, tool schemas or oversized media that could be removed or deferred.

*Effort/model ceiling.* The saving from changing effort or model, found by taking the published tradeoff curves on Anthropic's Cost Optimization page and applying them to the places where spend is most concentrated. This entry always has a low end and a high end, since nobody knows how much quality the change gives up until the eval has run.